**Does the organization-level folder setting affect migration too?**

*I left `allowedWorkspaceFolders` out of our device policy so the Claude Desktop migration to Claude Enterprise brings every folder. Is it fine to lock folders down in the admin console in the meantime?*

Hold off. A list configured under **Allow workspace folders** in **Organization settings > Capabilities** can restrict the migration just as the `allowedWorkspaceFolders` key does, which would undo your reason for omitting the key.

Since you're keeping the key out, wait until every user has finished migrating before you either pick **Allow only the folders on the list** or switch the setting off.